Hana wrote a single set of instructions for drafting changelogs and wants to share it as a Claude Code plugin. She is unsure whether it belongs in a flat command file or needs a deeper folder tree.

For a new plugin, skills are the preferred choice. A plugin's default place for them is `skills/`, with one `<name>/SKILL.md` per skill, such as `skills/changelog/SKILL.md`. The `commands/` directory holds flat Markdown command files, but `skills/` is preferred over it for new plugins.

With only one skill, Hana has a shortcut. A plugin loads as a single skill when three things are all true: it has `SKILL.md` at its root, it has no `skills/` directory, and it has no `skills` key. If she plans on several skills, she uses the `skills/<name>/SKILL.md` layout.